**Whole-request token comparison for Claude Sonnet 5.6**

A whole-request token comparison is how a migration to Claude Sonnet 5.6 gauges cost: take a few complete requests and compare their token usage. All starting models have this step. Claude Sonnet 4.6, Claude Sonnet 4.5, Claude Sonnet 4, and Claude Haiku 4.5 have further ones. Their users budget for more text and image tokens, update any code that rescales image coordinates, and, if they hold a Priority Tier commitment, plan capacity without Priority Tier.